An intern testing the feedback flow tries three awkward cases: the account lookup breaks, he backs out at the review screen, and he sends nothing when asked to describe his issue.

The error-handling table of the `tres-request-skill-update` skill, part of the TRES Finance plugin for Claude Code, gives Claude a response to each. The lookup is `get_viewer`, a TRES MCP tool called without arguments to find the submitter's organization name. If it fails, Claude continues with "Unknown org" as the submitter instead of stopping.

When the user cancels at the preview, Claude says "No problem — feedback was not submitted" and stops there. An empty description is handled differently: Claude asks again, because a description is required.